Lena, a student on a Pro plan, is about to try Claude Code cloud sessions for the first time. She has read that every cloud session runs in a cloud environment and worries that she must design one before she can send a single task.

Onboarding handles it. A user who has no environment yet gets one named **Default**, unless their organization has turned off personal environments. How it arrives depends on where onboarding happens. Web onboarding on Pro, Max, and Ultra provides **Default** automatically, so Lena receives it simply by onboarding in the browser. In CLI flows, Claude Code tries to create **Default** for the user, for example after this command sends the user's token:

```text
/web-setup
```